A quality engineer compares inspection methods and finds two nearly tied. The scores behind them were estimates, and she doubts that the small gap means anything, yet the report needs a recommendation.

The trade-study-report skill in the Claude for Manufacturing plugin covers this case. When the weighted totals in a trade study sit closer together than the scores' own precision justifies, such as a 6.8 against a 6.7 built from inputs good to one decimal place, it tells Claude to say so explicitly rather than present a false winner. Its example wording:

> "Options B and C separate by 0.1 on a scale where the individual scores are only confident to about 0.3. That is not a distinguishable result. The recommendation below is based on [stated reason beyond the score], not on B's marginally higher total."

The recommendation then rests on a stated reason beyond the score.